Halfway through tracing a family line, a genealogy agent often meets conflicting census records. Its developer added a rule: when a search tool returns a conflict, change the `thinking` setting in the very request that sends the tool result back. The requests all succeed, yet some of those responses contain no `thinking` block, and the error log is empty.

The timing of the change explains it. That request belongs to a tool loop, the run of tool calls and results inside one turn. When the thinking setting changes during a tool loop, the Claude API can drop thinking for that request, and it returns no error, so error monitoring won't catch it.

The agent should keep one thinking setting until the loop finishes and apply the new setting between turns.